# Claude Code: questions and answers

**What can be handed to Claude Code?**
Anthropic's coding product accepts a range of jobs, and its product page names a bug fix, a test and a multi-day migration as examples.

**Who controls what it may do?**
The user does, by setting its permissions. Steering and review also stay with the user, who can do both from the desktop, terminal, IDE, Slack or the web.

**Can it go from a reported issue to a pull request?**
Yes. Working with GitHub, GitLab and the user's command line tools, Claude Code reads issues, writes code, runs tests and opens pull requests, which are proposed changes submitted for merging.

**Is a terminal the only way in?**
No. A browser, the mobile app and Claude on desktop all give access, and Anthropic presents them as a fit for parallel work or coding on the go. A coding task can also be started in Slack.

**What has a user said about working with it?**
Anton Biryukov, a Staff Software Engineer quoted on the Claude Code product page, said that "Claude Code has dramatically accelerated our team's coding efficiency." He described writing EDA (exploratory data analysis) code in a notebook, where he pulls data, trains a model and evaluates it with basic metrics. He then asks Claude to convert the notebook code into a Metaflow pipeline. By his account, the process saves 1-2 days of routine work per model.